Whether an employer must pay out accrued PTO (paid time off) has no single answer across jurisdictions. Payout is mandatory in some, a matter of policy in others, and in still others it turns on how the accrual plan is designed. The research task is to find the state's rule and check for carve-outs covering accrual-cap or use-it-or-lose-it policies. This is how Anthropic's wage-hour-qa skill frames the issue for Claude in the employment-legal plugin of anthropics/claude-for-legal.